**A repository that won't load at the start of a Claude Tag session**

How often a repository fails to clone decides what to do about it. A single failure passes by itself, with a GitHub rate limit as one possible cause, so give it a few minutes and mention Claude again in that Slack thread. Repeated failures of one repository usually point to a missing grant for the channel or a connection that must be reconnected, which is work for the organization's claude.ai admin. Claude Tag reports either case with the words "Claude couldn't clone a repository for this session".